**A conversation about members' personal plugins in Claude Enterprise**

An administrator and an integration engineer discuss plugins whose `owner.type` is `user` in the Plugins API.

**Administrator:** Priya built a plugin in her personal marketplace, and her latest edit broke it. Can your script roll it back?

**Engineer:** No. Choosing the served version, the one people actually get, returns `403` on a member-owned plugin, and so does uploading a version. Priya picks the served version herself in claude.ai.

**Administrator:** What can the script do?

**Engineer:** It can read the details and download the files. It can delete the plugin when the marketplace source is `manual`. The plugin's shares say who can use it, and only Priya manages those, also in claude.ai.

**Administrator:** She says she saved a fix there, yet nothing changed.

**Engineer:** Content scanning is on for us, so a version saved in claude.ai or stored by a Git synchronization can wait for its scan. It is stored, and the served version stays where it was. Unpinned organization-owned plugins behave the same way, and a claude.ai save can wait on a pinned plugin too.

**Administrator:** The plugin's `content_scan` field should tell us how the scan went.

**Engineer:** That field does not cover a waiting version, and `updated_at` might not have moved either. I read the version itself, normally the newest, through `GET /v1/organizations/plugins/{plugin_id}/versions/{version}`.

**Administrator:** Suppose she leaves the company. Does the plugin disappear?

**Engineer:** It stays listed under her `user_id`, and filtering by `owner_user_id` still returns it, so we can review her content and remove it. It can remain even after her account is deleted, so we should not count on that deletion to remove it.